**Finding the specific error code after a failed approval**

Telling an endpoint-specific failure apart from other errors means looking into the response body as well as at the HTTP status. Suppose a client calls `POST /v1/organizations/spend_limit_increase_requests/{spend_limit_increase_request_id}/approve` on the Claude API to approve a pending spend limit increase request, and the call fails with the specific code `sandbox_egress_restricted` (status 403). That string is delivered in the body, at the path `error.details.error_code`.